**Briefing: Andrew Baker on Capitec's use of Claude**

Andrew Baker is Group CIO at Capitec, one of South Africa's largest banks by client volume. His remarks in Anthropic's customer story cover why the bank uses Claude, how its internet banking experiment went and what its engineers can now take on.

**On the choice of tool.** Once its guardrails were in place, Capitec let staff pick their own tools. Many engineers were asking for Claude Code, Anthropic's coding agent, before the bank rolled it out. Baker's assessment was this: "From a software development perspective, Anthropic was way ahead. The decision to use Claude wasn't even a decision." Developers work in Claude Code through Claude Enterprise, while Capitec's own servers reach Claude through Amazon Bedrock.

**On internet banking.** Capitec had resolved every year to fix internet banking and had never found the people. It then made the rebuild one of six AI experiments and gave it to one engineer working with Claude Code, who brought it to staff pilot in four months. "What he showed me after a month, I was truly shocked," Baker said. The single-engineer phase covered the build up to the pilot, and six engineers then hardened it for release. According to the story, the rebuilt service went to production in November 2026. Baker noted that the bank also learned about people: "The engineering challenge was easier than the human challenge."

**On the reach of engineering.** Speaking of the work that Capitec's engineering now gets to with Claude, Baker said, "The stuff that we get to now, we couldn't have dreamt of getting to."